A bookkeeping app's developer heard that a friend's coding agent improved after its fast model started asking a stronger one for plans. He wants to assume the same gain for his agent, which reconciles ledgers, and ship it without testing.

The feature in question is the advisor tool on Claude Platform, in beta under the header `advisor-tool-2026-03-01`. It pairs an executor model, which does the work, with a higher-intelligence advisor model that offers guidance. Its results are task-dependent, so a coding agent's outcome does not settle what a ledger agent will see. He should evaluate it on his own workload, for instance by running representative reconciliation jobs with and without the `advisor_20260301` tool in `tools`.

The gap between the models also matters. As the executor's own capability approaches the advisor's, the benefit shrinks, so the comparison should use the exact pair he plans to deploy.